Reading the logs of his invoice-matching agent, Dmitri sees the conversation history collapse halfway through an invoice. He had assumed the reset would wait until the invoice was done, and he suspects a bug.

The behavior is expected. His agent uses SDK-based compaction, set through `compaction_control` on `client.beta.messages.tool_runner` in the Anthropic Python SDK (0.74.1 or later). Compaction replaces the history with a summary when token usage exceeds `context_token_threshold`. The trigger is token usage, so task boundaries play no part.

The Claude Cookbook tutorial published on November 24, 2025 showed the same pattern with seven-step support tickets and a 5,000-token threshold. Its first compaction arrived after 2 of 7 steps of TICKET-3, and its second after 3 of 7 steps of TICKET-5. Dmitri should plan for a summary to appear mid-invoice. On Opus 4.6, server-side compaction is the recommended approach.